**Stripping all images from an agent's history**

Consider an agent on the Claude API that removes every image from its conversation before the next request. Switching from images present to images absent invalidates the messages cache, the level of the prompt cache that comes after tools and system. The same holds in the other direction. Agents built on computer use or browser use run into this through screenshots: whether screenshots are in the conversation affects the messages level.